Schema compilation is a step that the Claude API carries out for a JSON output schema, and for Claude Sonnet 5.6 requests it can produce a 429 or a 529 error. Both should be retried. Add that retry logic when you move structured outputs to Claude Sonnet 5.6. The same migration, whether it involves structured outputs or strict tool use, also calls for moving to the latest version of your SDK.